**My invoices are PDFs and I want fixed page dimensions for Claude's bounding boxes. Will the oversized-image setting lock them?**

Not for an uploaded PDF. The `transformations` field, which holds `"oversized_image": "error"`, isn't accepted on a `document` block in the Claude Messages API. PDF pages get rasterized to images server-side at dimensions you don't control, and coordinates returned for them can't be reliably mapped back onto the page.

An image block nested inside a document's content is different: it accepts `transformations` like any other image block.

For invoice coordinates, rasterize the pages yourself, resize them to fit the model's limits, and send them as image blocks with `"transformations": { "oversized_image": "error" }`.